While buying Claude on her laptop, a nurse named Adaeze ignored a text message containing a code, since her phone was charging in another room. The purchase ended with a declined card.

The code may have been part of 3D Secure (3DS) verification, an authentication process that some card transactions require. When a payment to Anthropic for Claude requires 3DS, the authentication has to be completed successfully, and leaving it unfinished is one of the common causes of a decline. The step may involve entering a one-time password sent to the registered mobile device, or confirming the transaction through the bank's app or website.

On her next attempt, Adaeze should keep her registered phone within reach, enter the one-time password if she is asked for one, or approve the payment in her bank's app or website. This check applies only to transactions that require 3DS.